**Q: Since both types in the Anthropic Terraform provider describe the same workspace, I can just edit `anthropic_workspace` to `anthropic_beta_workspace` in my `resource` block and apply, right?**

That edit doesn't move the workspace. When only the type in the `resource` block changes, the outcome depends on `deletion_protection`. While `deletion_protection` is on, the plan fails. With it off, the plan archives your existing workspace and creates another one in its place. To keep the workspace you have, add a `removed` block with `lifecycle { destroy = false }` for the old address and an `import` block for the new address. Before Terraform 1.7, run `terraform state rm` on the old address and `terraform import` on the new one.